**InvokeModel as the route to on-demand compaction on bedrock-runtime**

InvokeModel is the API through which Amazon Bedrock (bedrock-runtime) makes on-demand compaction available. The feature, which summarizes a Claude conversation when the application asks, is in beta, and on this platform the `compact-2026-09-04` beta is sent in the request body. Supported models:

- Claude Opus 5.6, 5.5, 5, 4.8, 4.7, 4.6
- Claude Sonnet 5.6, 5.5, 5, 4.6
- Claude Haiku 5.5
- Claude Fable 5.2, 5.1, 5
- Claude Mythos 5.2, 5.1